A real-estate listing analyzer tracks batch jobs with a strict state machine: started, optionally paused once, finished. It crashes on a job that pauses a second time, and on another whose first report is a pause.

Both sequences are valid for a workflow run, the job an agent starts under dynamic workflows in Claude Managed Agents (beta). One run may pause and resume several times, producing `workflow_run.status_running` and `workflow_run.status_idle` in alternation.

The second crash comes from timing at the session budget. When the budget is reached, open runs pause, but a model request already in flight can still start a new run during that pause. Such a run might report `workflow_run.status_idle` as its very first status event, without any earlier `status_running`.

The tracker should permit repeated running and idle transitions, and accept an idle event for a run it has never seen running.